**Q: I'm new to the clinical trial protocol skill for Claude Code. What should I expect to see on screen when the operations and statistics step wraps up?**

Step 4 of the clinical-trial-protocol skill, in Anthropic's anthropics/life-sciences repository, tells Claude to finish with a concise summary. It gives the intervention name, protocol version and date, the Step 4 completion status, the sections generated, the operations file with its size, the sample size results, a DRAFT disclaimer and next steps. In the skill's example summary, the sample size results appear like this:

```
📊 Sample Size Calculation:
  • Primary Endpoint: [Endpoint name]
  • Sample Size Per Arm: [n_per_arm]
  • Total Enrollment Target: [adjusted_n_total]
  • Power: [power]%, Alpha: [alpha]
```

So the example reports the primary endpoint, sample size per arm, total enrollment target, power and alpha.